**Are Claude Tag settings writes atomic? I'm designing retries for a provisioning job.**

For refused values, the settings are all or nothing. If the Claude Tag API (beta, Claude Enterprise only) refuses any value in a request's `settings` object, it stores no setting from that request. For example, valid `instructions` sent with an archived environment in `environment_id` produce a `400`, and the instructions aren't saved either.

Channel setup is not rolled back. When a Set Up Slack Channel request carries a refused value, a channel that the request set up stays set up, without any of those settings. Your job should fix the bad value and send all the intended settings again, for instance through Update Slack Channel.